**How a Claude Code worktree cleanup hook learns which directory to delete**

A script that cleans up hook-created worktrees needs the directory's location. Claude Code supplies it as an absolute path in the event's JSON input, which a command hook reads on stdin, next to common fields such as `session_id` and `cwd`. For the `WorktreeRemove` event, that field is `worktree_path`:

```bash
jq -r .worktree_path
```

Returning JSON from this hook has no effect, since Claude Code discards its output fields, `continue` and `systemMessage` among them.